Users of a report-writing app see the same sentences twice after an interrupted Claude reply picks up again. The Ruby developer behind it uses `client.beta.messages.stream` with `resumption` enabled and the `resumption-2026-10-08` beta, and she prints every text event in a `stream.each` loop. She was about to write code that compares strings to remove the duplicates.

The repetition is expected in this beta. A response can stop in the middle of a block, and when the turn is resumed, the response repeats the output of that block. The Anthropic Ruby SDK marks the repetition: events for the repeated output have `replayed` set to `true`, and `stream.text`, which iterates over text deltas, skips them.

```ruby
# stream: the resumed turn, from client.beta.messages.stream
stream.text.each do |text|
  print(text)
end
```

If she keeps her own event loop, she checks `replayed` on the events.